A side panel in a patent-search tool tails the helper that reads prior art. The developer copied the exit condition from the main session loop, which waits for `session.status_idle`, and needs to know whether it fits here.

It needs one change. In a Claude Managed Agents (beta) multiagent session, each subagent has its own thread with its own event stream, opened in the Python SDK like this:

```python
stream = client.beta.sessions.threads.events.stream(thread_id, session_id=session_id)
```

When draining a per-thread stream, the loop breaks on `session.thread_status_idle`. Idle doesn't always mean the helper is done: the thread is awaiting input, or it is paused at the session's shared budget with `stop_reason: budget_reached`. The panel therefore checks the event's `stop_reason` as it would for the session-level idle. The field has the same shape as `session.status_idle.stop_reason`, so the existing handling code can be reused.